**Per-turn search counting in non-interactive Claude Code**

Each new `claude -p` run begins with a reset search limit, including runs that use `--continue` or `--resume`. Sending the next message once Claude has finished responding resets it too. The reason is that non-interactive mode and the Agent SDK count WebSearch calls by turn, the span between your message and the end of Claude's response, instead of by session. Two environment variables provide more searches there: `CLAUDE_CODE_WEB_SEARCH_REFILLS_PER_HOUR` sets a refill rate, and `CLAUDE_CODE_MAX_WEB_SEARCHES_PER_SESSION` raises the cap.